**Q: Owner cancelled a provisioning link before anyone used it. Which activity type?**

That is `ccr_agent_proxy_provisioning_link_revoked` in the Compliance API activity feed (`GET /v1/compliance/activities`). It records that an organization owner revoked an unfilled agent proxy provisioning link, meaning one of the one-time links that let a teammate submit a credential into an agent proxy profile without holding the owner role. The activity carries `link_id` and `profile_id`, the agent proxy profile the link targeted (for example `"capp_01HX..."`).

A different activity covers the case where a credential was already submitted and the owner rejected it: `ccr_agent_proxy_provisioning_credential_rejected`, which records that the credential and its disabled rule were deleted and the link was revoked.